### Copied the prompt, so we match production?

**Asker:** I pasted our live system prompt into the eval script and call the Claude API from there. Same prompt, same behavior as the product, I assume.

**Answer:** The prompt is one of five things to diff against what actually ships. The others are the tool definitions, the model version, the sampling parameters and the scaffolding (the code around the model call). A second problem is that your script makes its own call. A re-implemented call silently measures a different setup, so nothing warns you that the two differ. Have the runner call the app's real entry point, then diff all five items between the eval and production to confirm that they match.